**Inferring provider, endpoint and dimensionality from a model name**

Provider types, endpoints and dimensionality can all be worked out automatically from a model identifier when a registry already knows the model. A registry of this kind, covering 29 embedders, 34 LLMs and 16 rerankers for a total of 79 models, is built into the GoodMem plugin. GoodMem's entry in the Claude plugin marketplace says the automatic inference means less manual setup.